**Making Claude handle every teammate's request the same way**

For an instruction to hold across all threads in a Slack channel, whoever starts them, begin it with "remember for this channel", which stores it in channel memory. No time or frequency is needed, because the role acts as requests come in:

```text
@Claude remember for this channel: when someone tags you on a request, check whether it duplicates something already reported, answer it directly if the answer exists, and otherwise route it to the right owner with a one-line summary.
```

The result is Claude Tag's automatic triage role.